A model released after your self-hosted Claude Managed Agents server's version has no single setup procedure. Servers calling the Claude API or Amazon Bedrock usually discover it themselves, while Google Cloud, Microsoft Foundry and model gateway setups need a mapping added to the settings. Any such edit has to be followed by a restart of the servers. To learn which path applies, look at the value of `inference.provider` in the server's settings file.